**Q: Does the Antwork plugin for Claude only cover the big platforms like Instagram and X? I post a lot on Mastodon and Bluesky.**

No, its reach is wider than that, and both Mastodon and Bluesky are supported. The Antwork listing in the Claude marketplace names 14 networks: Instagram, TikTok, LinkedIn, YouTube, X, Facebook, Threads, Pinterest, Bluesky, Mastodon, Discord, Telegram, Slack and Google Business Profile. Antwork says you can plan, draft, schedule and publish across these 14 from chat, so Discord, Telegram, Slack and Google Business Profile are included alongside Instagram and X.